A freelance web developer notices that her client's dashboard appears all at once after a blank pause, and the client wants it to feel deliberate. She looks at how the Canopy build plan handles both the wait and the arrival. The plan describes a JIRA-like app in Anthropic's archived riv2025-long-horizon-coding-agent-demo repository. For the wait, it lists three loading states: skeletons (placeholder shapes with a shimmer animation), a rotating circle spinner set to 1s infinite, and a progress bar with a smooth width transition. For the arrival, it calls for an orchestrated entrance, meaning elements appear in a timed sequence. On page load, cards are staggered with a 50ms delay each. Board columns slide up with a 100ms delay each, and issue cards fade in with slight upward motion.